**Data in your bucket that your team can't read**

Prompts, responses and model reasoning from an Enterprise Frontier Safeguards workspace (beta, Claude Platform) are sent to a bucket you own, yet owning the bucket doesn't make them readable to your team. They are encrypted in Anthropic's format and are called Sealed Safety Data. A destination bucket for them has to be chosen, or the Claude Console can't create the workspace with Enterprise Frontier Safeguards. That choice is made under **Sealed Safety Data storage**.